**After a long agent run, Claude Fable 5.2's handoff confuses teammates who weren't watching. What should I prompt?**

Those readers usually haven't seen the tool calls or files, so the report must stand alone. Anthropic suggests a system prompt section headed "Communicating clearly" that begins:

```text
Write for an intelligent but low-context reader.
```

It asks for self-contained messages with key points in the first few sentences, plain words, and no terms or abbreviations coined during the work. It also asks the model to write mostly in the style of ASD-STE100 Simplified Technical English: short sentences carrying one idea each, active voice, and one consistent word per thing. Connected ideas go in flowing prose, with bullets reserved for lists of separate items. Adapt it to your readers and product.